**My "silent step" counter fires on every single step with Claude Fable 5.2, even when the model is clearly working through findings. What am I counting wrong?**

Check `thinking.display`. At the default, `"omitted"`, every `thinking` block is empty, so the updates Claude Fable 5.2 writes between tool calls look like silence to your counter. Set `display` to `"updates"` (beta, `thinking-display-updates-2026-08-18` header) or `"summarized"` before you count.

A step counts as silent when it calls tools and gives the user nothing to read, meaning no `text` block and no `thinking` block containing text. Track how many of those happen consecutively, and send the model a reminder to speak up once several pass in a row. The technique depends on mid-conversation system messages, so it works only on platforms that support them.